**Can an MCP server without OAuth go behind the tunnel?**

It should not. In Claude Enterprise, an MCP server is a suitable target for a tunnel route only if it requires OAuth. One other kind of target is allowed: the OAuth authorization server, if sign-in needs it. An authorization server hosted inside your network, or one with a source-IP allowlist that shuts Anthropic out, is reached for sign-in through the tunnel, and that takes a separate route in the tunnel stack.